**My invoice extractor has deeply nested fields. Surely plain instructions can't hold a shape that complicated now that I can't seed the reply on Claude 4.6?**

They often can, and that's the first thing to test. Claude 4.6 and later models, along with Claude Mythos Preview, return a 400 error when the last assistant turn is a prefill (a partial reply for Claude to continue), but newer Claude models can reliably match complex schemas when told to. Describe the structure that you want and ask Claude to conform to it. Results are especially dependable when your application retries a request whose output doesn't fit. If you'd prefer a dedicated mechanism, the structured outputs feature is built to make Claude's responses follow a given schema.